An operations manager at a logistics company has added a legal plugin to Claude for the in-house counsel's team. Colleagues keep asking him how to phrase a request so that Claude actually uses it.

The plugin is CoCounsel Legal, from the Claude marketplace, and it includes a skill named `cocounsel-legal:deep-research`. The skill carries a description that tells Claude when to use it. According to that description, Claude should use the skill whenever a user specifically requests legal research or Westlaw Deep Research, or asks for CoCounsel Legal support. The description also spells out the lowercase form, "cocounsel legal support."

His advice to the team follows from those triggers: name the task or the product directly. A lawyer might write "Please do legal research on this contract question" or "Run Westlaw Deep Research on this issue," and either wording matches a condition in the skill's description.